**A failed save calls for another save, never another refresh**

Once `auth.claude.com` has issued new tokens for a Linked billing customer (Claude Platform OAuth, in beta), the old refresh token is already replaced, so a storage failure can't be fixed by refreshing a second time. Anthropic's Python sample keeps the connection locked and attempts the write five times with exponential backoff. If none succeeds, the tokens reach you on the exception. Check that attribute, which stays None for every other kind of hold, and save its contents. It is `new_tokens` on `RefreshOnHoldError`:

```python
error.new_tokens = tokens
raise error
```